A backend developer at a ticketing company types nearly the same request every week, asking her coding assistant to look for slow spots, and she keeps forgetting which wording worked best. Claude Code lets her save the prompt as a custom slash command, a markdown file stored in `.claude/commands/`. Anthropic's November 25, 2025 article on CLAUDE.md files gives an example called `performance-optimization.md`, which becomes `/performance-optimization`. It tells Claude to review seven areas: database and data access, algorithm efficiency, memory management, async and concurrency, network and I/O, frontend performance, and caching. The code under review arrives through the `$ARGUMENTS` placeholder, which sits at the end of the file:

````markdown
**Code to review:**
```
$ARGUMENTS
```
````

She writes the checklist once, and each time she runs the command she passes the file or code she wants examined.